**I'm on the AWS setup screen in Anthropic's Verification Portal, but our platform engineer is the one with admin rights. Where do I find something I can paste into a ticket for her?**

Click **Or use the AWS CLI** to see the commands, then send them to her. The person who links an account in the Verification Portal doesn't have to be the cloud admin, and passing the setup commands along is the expected route when the two are different people. Note in the ticket that the commands must run unchanged in the AWS account whose ID you entered, since verification checks for exactly that setup. After she finishes, click **I've granted access**.